A product engineer previews his meeting-notes app in an ordinary browser tab, and the startup call crashes the page. On another attempt the call never returns at all.

That call is `config()` in the Zoom Apps SDK. The troubleshooting guide in the Zoom plugin from Anthropic's knowledge-work-plugins repository separates three cases.

When the app is not running in the Zoom client, `config()` throws an error. This is expected in a browser, so the guide says to wrap the call in try/catch and show a browser fallback UI:

```javascript
try {
  const config = await zoomSdk.config({...});
} catch (error) {
  // show browser fallback UI
}
```

When `config()` fails inside Zoom, he should check that the capabilities match the scopes. When it hangs forever, the SDK is not initialized, and the guide recommends adding a 3-second timeout fallback.